**Design note: token totals versus per-minute peaks on the Claude Console Usage page**

The Usage page of the Claude Console (platform.claude.com/usage) presents input tokens in two ways, and each suits a different planning question.

The first view is volume. A chart shows input and output token counts, and the usage statistics give total input and total output tokens for whatever filters are selected. This describes how much traffic there was over the period.

The second view is pace. A separate rate limit use section compares input and output tokens per minute with the overall rate limit, either ITPM (input tokens per minute) or OTPM (output tokens per minute). It covers one model at a time, and a dropdown in its upper left corner switches the model.

The input chart in that section is titled "Rate Limit Use + Caching - Input Tokens" and carries three things:

- the hourly maximum number of uncached input tokens per minute;
- the cache rate, defined as the percentage of input tokens read from the cache (if 60 of every 100 input tokens are read from the cache, the rate is 60%);
- the current ITPM rate limit.

Two details matter when reading it. The plotted value is each hour's maximum, and it counts uncached input tokens only.

For capacity planning, the rate limit visualizations serve three purposes: identifying when the organization hits peak use, identifying which specific rate limits need to be increased, and working out how to increase the caching rate.